**Evaluating code inside a page without `return`**

Reading from the DOM, `window` or a page's own variables is possible in the Claude Messages API browser toolset by executing JavaScript in the page context. One rule governs how the code is written: `return` must not be used, because the result is the value of the last expression. The script goes in the `text` field:

```json
{ "text": "typeof window" }
```

Inputs of this shape go to the action named `javascript_exec`.